`https_pivot.claude.ai_0` is the name prefix of the folders that hold Claude for M365 stores on Windows. They live under `%LOCALAPPDATA%\Microsoft\Office\16.0\Wef\webview2`, and this PowerShell command finds them:

```powershell
Get-ChildItem -Recurse -Depth 8 -Directory -Force "$env:LOCALAPPDATA\Microsoft\Office\16.0\Wef\webview2" |
  Where-Object Name -like 'https_pivot.claude.ai_0*'
```

A store in the older format is two folders, one ending in `.indexeddb.leveldb` and one ending in `.indexeddb.blob`, which holds attachments. In the newer format, the store is a single folder named exactly `https_pivot.claude.ai_0` inside an `IndexedDB` folder.